How long should a status page say "pending"? The developer of a chess-coaching app is adding timers to an internal dashboard after pointing a workspace, which had no bucket before, at the company's Amazon S3 bucket.

For customer-owned storage in Enterprise Frontier Safeguards (EFS, in beta), which keeps Sealed Safety Data in your own cloud account, three timers are worth showing:

- **10 minutes:** the change usually takes effect within this time, though it can take longer.
- **2 hours:** if the change also turns off Anthropic Human Review, that can take up to this long. Until it's off, Anthropic's review team might still review the workspace's data.
- **4 hours:** if nothing new has appeared under `slab/` or `safeguards-data/slab/` by this point after the change, contact your Anthropic account team.

Passing 10 minutes with no objects is therefore not yet the escalation point.